**If our Inference hooks server denies an uploaded file, that guarantees Claude never sees any of its contents, doesn't it?**

Not entirely. When a Claude Enterprise organization has file checks on, your AI security server receives a file frame and answers it with the usual verdict: HTTP 200 and a JSON body with an `action`. An `allow` lets the file proceed. A `deny` refuses that upload, meaning Anthropic neither stores the file nor passes that copy to Claude.

```json
{
  "action": "deny",
  "deny_reason": "This file is not allowed by your organization's policy."
}
```

The gap is text that the app reads by itself and sends along with the message, which a file deny might not stop. Also expect that the member might not see your `deny_reason` on this kind of frame.